Late one evening, a newly promoted restaurant manager is talking with Claude about why he finds it hard to hand tasks to his staff. The conversation helps, but he knows a single chat won't change the habit. He wants to keep working on the topic over time.

Because his Cloverleaf account is connected, he has a direct route. The Cloverleaf plugin for Claude, which brings Cloverleaf's assessment-based coaching into Claude, lets a user start an ongoing Cloverleaf coaching plan on a topic from their conversation. Starting the plan takes one click. For this manager, the topic is delegation, the subject he was already discussing with Claude. The plugin's tool list includes one named `startCoachingPlan`. Using the plugin requires a Cloverleaf account with completed assessments.